**Interview script: probing a candidate on Claude agents that think between tool calls**

Show the candidate Anthropic's inventory agent (Python SDK, `claude-opus-5-6`, adaptive thinking, one `get_record` tool). Model answers follow each prompt.

**"One version of `ask()` prints a tool call for MUG-7 and ends. Why?"** It appends `{"role": "user", "content": question}` and calls the request function `send()` a single time. No result ever reaches Claude. The later version repeats `send()` in a `while True` loop and supplies results, so an answer is produced.

**"That loop makes three requests for the MUG-7 question. How many assistant turns is that?"** One. A turn can cover several requests, and Claude thinking again after each tool result inside it is called interleaved thinking.

**"What did the thinking change in the sample run?"** It picked the second lookup. With 140 units and 45 weekly sales, Claude estimated about 3 weeks of stock and fetched supplier SUP-2. The 4-week lead time then implied a shortfall of about 1 week. A careful candidate adds that the records are invented and the printed reasoning and answer are illustrations.

**"How does the agent encourage that reflection?"** Each request includes this `system` prompt next to adaptive thinking: "After each tool result, reflect on what it shows and plan your next step before you act."

**"A colleague wants to shorten the thinking text before storing it. Your response?"** Decline. Edited or rebuilt thinking blocks make the Claude API return a 400 error. The response goes into the history untouched, ahead of the tool result:

```python
messages.append({"role": "assistant", "content": response.content})
```